# Reading session status in Claude Code agent view

Agent view, a research preview opened with `claude agents`, lists Claude Code background sessions as rows. A peek panel lets you check on a session and reply without attaching to the full conversation. Releases v2.1.205 through v2.1.210 reshaped how these surfaces report status.

The row summary changed first. Until v2.1.205 a row could show a raw tool invocation or a `done/total` count. That release replaced them with the session's own one-line report, cut at 64 columns, and gave rows grouped by directory a colored state word at the start. Version 2.1.206 removed the 64-column limit, so summaries filled the row's remaining width and were truncated only at the terminal's right edge.

State became steadier too. In v2.1.205, a turn containing no readable text stopped flipping a session back to `Working` and left its previous state in place.

The peek panel supplies what the row cannot fit. Version 2.1.205 had it open with the full status sentence and, for a session waiting on you, the exact question above the reply input. Version 2.1.207 had it open with the sentence the row truncates and show a blocked session's wait as one line, such as `waiting 3m`.

One signal lives outside agent view. In a regular `claude` session, v2.1.205 made the prompt footer's `←` hint count the background agents waiting on you, as in `← 2 agents`. Third-party providers kept the plain `← for agents` form until v2.1.210 brought the count to every provider.